While turning Claude settings into plain-language rows for an internal wiki, a technical writer meets a value that reads true and drafts the line "Claude removes sensitive data from our chats". He then looks for the admin switch to link to and cannot find one.

The value is `content_redaction_enabled`, from the Compliance API endpoint `GET /v1/compliance/organizations/{organization_id}/settings`, and his draft overstates it. The Boolean reports whether content redaction applies to the organization. It does not mean that Claude removes sensitive data from conversations, so that line has to go.

The missing switch is expected as well. Admins cannot change this setting directly. It depends on arrangements with Anthropic, such as the HIPAA configuration or organization-wide zero data retention. An accurate wiki row says only whether content redaction applies and notes that the value follows from those arrangements.